With a stack of proposed fixes in front of her and a release approaching, a QA engineer needs to know how to bring them in without breaking the product. The fixes came from the attack surface analysis in the Claude Security plugin for Claude Code, where each proposed change is a patch file that the user applies when they choose. No patch has been tested, so each should be read before it is applied.

The analysis can also supply a regression suite, from its default attack surface reduction stage, as a patch of its own. The order to follow is:

1. Apply the regression suite's patch first.
2. Run the suite.
3. Apply the patches that the suite tests.
4. Run the suite again.

The two runs give her a result from before the patches and one from after.